A test coordinator is cataloguing everything a connector could touch before his team adopts it, and he wants the less obvious capabilities written down too. Going through the TestChimp MCP tool list in the Claude marketplace, he finds four bot tools: `ack-bot-events`, `get-bot-compat`, `get-bot-credentials` and `get-bot-profile`. Two more relate to meetings, namely `get-meeting-set` and `get-meeting-transcript`. The remaining names in his notes are `approve-agentwatch-pairing`, `get-manual-session-details`, `get-batch-view-url` and `get-last-run-workflow-detail`. All ten appear among the tools that TestChimp MCP lists, alongside its tools for issues, test scenarios, execution history and ephemeral environments, so his catalogue of TestChimp MCP now covers bots, meetings, manual sessions and workflow runs as well.